**Which Zoom Client View event reports join metrics, PiP or host claims**

When an app built on the Zoom Meeting SDK Web Client View needs host claim status, the event to listen for is `onClaimStatus`. Picture-in-picture (PiP) status arrives through `onPictureInPicture`, focus mode through `onFocusModeStatusChange`, and virtual background status through `onVbStatusChange`. Metrics about joining the meeting come from `onJoinSpeed`. In every case the event name and a callback taking `data` are passed to the `inMeetingServiceListener` method of the `ZoomMtg` singleton.

```javascript
ZoomMtg.inMeetingServiceListener('onPictureInPicture', (data) => {
  console.log('PiP status:', data);
});

ZoomMtg.inMeetingServiceListener('onClaimStatus', (data) => {
  console.log('Host claim status:', data);
});
```